**We have a helper that wraps function output in a `tool_result` block. Can we reuse it unchanged for Claude Managed Agents?**

No, because the two APIs take the result of a custom tool (a tool that you define yourself) in different forms. Your helper suits the Claude Messages API. There, Claude's response contains `tool_use` blocks, and you return each outcome as a `tool_result` block in the next request.

Managed Agents works with events. A call reaches you as an `agent.custom_tool_use` event, and you reply to an allowed call by sending a `user.custom_tool_result` event.

The function that does the work, such as a weather or order lookup, can stay as it is. What needs a second version is the wrapper: a block in a follow-up request for one API, an event for the other.